**Reporting a bug or checking what changed**

If you hit a bug in the Claude Agent SDK, report it as a GitHub issue; if you want to see updates, bug fixes, and new features, read `CHANGELOG.md`. Which repository you visit depends on your language. Python SDK users go to `anthropics/claude-agent-sdk-python`, while TypeScript SDK users go to `anthropics/claude-agent-sdk-typescript`.